Being allowed to send a message on Claude Platform on AWS is a different IAM permission from being allowed to count tokens or submit a batch. A message goes to `POST /v1/messages` and needs `CreateInference`. A token count goes to `POST /v1/messages/count_tokens` and needs `CountTokens`. A new batch goes to `POST /v1/messages/batches`, and the action that authorizes it is `CreateBatchInference`.